# Worked Example: A Day with an `ant` Login Inside Claude Code

Priya builds against the Claude API and signed in this morning with `ant auth login`, so her credential is an OAuth profile holding a short-lived token.

**Starting Claude Code.** She does not have `CLAUDE_CONFIG_DIR` set, so Claude Code resolves profiles just as `ant` does, and so would the Claude Agent SDK. Had she set that variable to a directory containing its own profile (one named `claude-code-` plus eight characters), the shared resolution would not hold.

**After lunch.** Priya runs Claude Code with its Bash sandbox turned on. A sandboxed `ant` call cannot write a renewed token, and the consequence may be a fresh sign-in. She checks `ant auth status`, sees that the `expires` time is already behind her, and types this before anything else:

```
! ant models list
```

The leading `!` makes the command run outside the sandbox, where the restriction on saving the renewed token does not apply.

**End of the day.** Her shell exports `ANTHROPIC_BASE_URL` with the address of a gateway. Her `ant` is newer than 2.9.0, the release from which logout revokes tokens as well as deleting them. Revocation is sent to the profile's saved `base_url`, otherwise to `ANTHROPIC_BASE_URL`, so the gateway could receive her tokens. She runs:

```sh
env -u ANTHROPIC_BASE_URL ant auth logout
```

That removes the active profile's tokens; adding `--all` would delete every profile. In PowerShell, which lacks `env`, she would open a new window and enter `$env:ANTHROPIC_BASE_URL = $null; ant auth logout`.